**`ccr_agent_proxy_credential_rotated` isn't recorded for API secret replacements**

`ccr_agent_proxy_credential_rotated` is the Activity Feed event you see when a person enters a replacement secret for a Claude Tag Bundle credential in claude.ai, and in that case the credential receives a new `id`. Despite the name, the event doesn't cover a secret replaced with a request to the Claude Tag API. That request records `ccr_agent_proxy_credential_updated`, and the credential's `id` stays as it was. The Claude Tag API is in beta and available to Claude Enterprise organizations only.